**I want to schedule a reminder for when our retired EFS bucket and key can finally be decommissioned. Which value do I read? We use C#.**

Read `ExpiresAt`. Retrieve the Google Cloud project's data controls with the data controls API (beta, on the Claude API), find the old key in `RetiredKeys` or the old bucket in `RetiredBuckets`, and keep it working until the time listed there.

Go spells the field `ExpiresAt` too, Java and PHP call it `expiresAt`, and the API name is `expires_at`. An entry appears only after Enterprise Frontier Safeguards (EFS, in beta) stops using the key or bucket for new data. Until the expiry time, the access you granted must remain, because Anthropic needs it for data already stored.